# Migration guide: stop rewriting the top-level `system` field

A shop assistant on Claude Opus 5.6 rewrites its `system` string whenever a promotion starts mid-chat. Each rewrite alters the beginning of the prompt and invalidates the prompt cache for everything after it. The Claude Messages API offers mid-conversation system messages as the replacement: `role: "system"` entries inside `messages`.

**1. Confirm that caching is on.** The request needs `cache_control`, either as the top-level automatic caching field or as an explicit breakpoint on a content block. Adding a system message writes no cache entry on its own, and with caching off there are no savings to keep.

**2. Mark the stable prefix.** Choose the last block that is identical from request to request: the end of `system`, the end of the tool definitions, or a settled point in the history.

**3. Append the instruction behind that marker.** The prefix hash is untouched, so the cache hits.

```json
[
  { "role": "user", "content": [
    { "type": "text", "text": "Which jackets are waterproof?",
      "cache_control": { "type": "ephemeral" } }
  ] },
  { "role": "system", "content": "Mention that shipping is free this week." }
]
```

**4. Advance the breakpoint on the next turn.** This message has no `clear_at`, so it joins the stable history. Once the breakpoint is past it, whether moved by your code or by automatic caching, it is read from cache like any other turn.

**5. End the promotion with another message.** Append "Free shipping has ended" as a new system message. Editing or removing the earlier one invalidates the cache from there on. On models with preserved thinking it also invalidates every later thinking block, and the request can get a 400 error.

Guidance meant for one turn should be sent with `clear_at: "next_user_message"` from the outset (beta header `mid-conversation-system-clear-at-2026-08-21`) and left where it is.